# How to send Claude Code logs to a separate collector

Suppose your organization wants Claude Code's OpenTelemetry metrics in one collector and its logs in another. As an administrator, you route a single signal (one kind of telemetry) by setting its per-signal variable in managed settings. These steps are not for sessions that export to the Enterprise Admin Console's collector.

```json
{
  "env": {
    "CLAUDE_CODE_ENABLE_TELEMETRY": "1",
    "OTEL_METRICS_EXPORTER": "otlp",
    "OTEL_LOGS_EXPORTER": "otlp",
    "OTEL_EXPORTER_OTLP_PROTOCOL": "grpc",
    "OTEL_EXPORTER_OTLP_ENDPOINT": "https://collector.example.com:4317",
    "OTEL_EXPORTER_OTLP_LOGS_PROTOCOL": "http/protobuf",
    "OTEL_EXPORTER_OTLP_LOGS_ENDPOINT": "https://logs.example.com:4318/v1/logs",
    "OTEL_EXPORTER_OTLP_LOGS_HEADERS": "Authorization=Bearer example-token"
  }
}
```

1. **Set the generic destination.** Metrics have no per-signal values here, so they use the generic endpoint and the `grpc` protocol.
2. **Override the endpoint and protocol for logs.** A per-signal endpoint or protocol takes the place of the generic one for that signal, so logs travel over `http/protobuf` to the second collector.
3. **Add the logs credential.** Headers behave differently from endpoints. Claude Code merges a per-signal headers variable with the generic `OTEL_EXPORTER_OTLP_HEADERS` instead of substituting it. If you later add generic headers, logs will carry both sets.

Put these values in managed settings rather than asking developers to export them. On Claude Code v2.1.217 or later, a developer-set per-signal variable that conflicts with a managed one is removed at startup, and a managed `OTEL_EXPORTER_OTLP_HEADERS` removes the per-signal headers variables that developers set.

The per-signal credential in step 3 has a locking effect of its own. Once managed settings hold a credential for one signal, Claude Code removes any endpoint a developer set for that signal, which here means a developer's logs endpoint.